**Q: The Claude Approvals check is holding up merges while we rethink our rules. Can I keep seeing its verdicts without it gating anything? And does that pause the charges?**

You can stop the blocking, but not the charges. First stop requiring the **Claude Approvals** check on branches other than the default branch. Then put this line in every policy file in the repository, such as `.claude/approvals.yml`:

```yaml
mode: observe
```

In observe mode, the check shows what the policy would decide and Claude doesn't approve. If you have an organization policy, exclude the repository from it by adding `"!org:<repository>/**"` to the `paths` of every organization rule, in the policy's config repository.

The check then normally stops blocking. Classifiers that the policy names, such as `claude/code_review`, still run and are still billed.